**Of the AWS routes to Claude, which one has classifier refusals on the most models?**

Amazon Bedrock (bedrock-runtime) does, with eleven models, ahead of Claude Platform on AWS with nine and Amazon Bedrock with eight. A classifier refusal is a normal response with no answer or only part of one, returned when a safety classifier declines the request. On bedrock-runtime, the feature has the status Available in the Messages API for:

- Claude Fable 5.2, Claude Fable 5.1 and Claude Fable 5
- Claude Mythos 5.2 and Claude Mythos 5.1
- Claude Opus 5.6, Claude Opus 5.5 and Claude Opus 5
- Claude Sonnet 5.6 and Claude Sonnet 5.5
- Claude Haiku 5.5